**How much work does a new signing key create?**

Two verifications are enough: a single checkpoint bearing the new key's signature, and a consistency proof that links your saved checkpoint to it. All older entries of the beta Access Transparency transparency log are then covered, as each checkpoint is a signed commitment to the log's entire history. You get 30 days or more to prepare for a planned rotation. For the switch date, the changes it brings and the timing of your `axt-verify` upgrade, consult Anthropic's published key fingerprints.